**Q: First week with this. My Compliance Access Key pulls chats without trouble, so I figured it would pull the activity log too. Why doesn't it?**

The two use different scopes, which are the permissions attached to a key. Chats need `read:compliance_user_data`, while the Compliance API Activity Feed at `GET /v1/compliance/activities` accepts `read:compliance_activities` or the read-only audit scope `read:org_audit`. A Compliance Access Key (`sk-ant-api01-...`) created with neither of those two gets a 403 `permission_error` on the feed.

Scopes can't be added to an existing Compliance Access Key, so you have two options. Create a new key that includes `read:compliance_activities`, or use a Claude Console Admin API key that carries it. An Admin API key created while the Compliance API was not enabled lacks that scope.